**Corrected the MCP server's document, but hours later nothing changed**

A corrected `resource` value that stays ignored for hours can come from a failed metadata read, even if the read that failed was of the other document. Claude stores the MCP server's and the authorization server's metadata as one saved copy when an MCP tunnel connector in Claude Enterprise uses split metadata or a Tunnel OAuth configuration. If one of the two reads fails, Claude may go on using that copy for up to 24 hours, and fixes to both documents are delayed.